**When the Zoom plugin's debug-zoom-integration skill applies**

The debug-zoom-integration skill, part of the partner-built Zoom plugin for Claude in anthropics/knowledge-work-plugins, names five kinds of failure that it is meant for: auth, webhooks, SDK joins, MCP transport and real-time media workflows. In each case the skill's aim is to isolate the layer that is failing first and to propose a fix only after that.